**Routing one specific 400 to its own recovery path**

To give a failed thinking-block prefix check its own handling, code first has to pick it out from other bad requests to the Claude API. The prefix check rejects a thinking block when something before it changed after Claude, for example `claude-sonnet-5-5`, produced it. All 400 errors share the type `invalid_request_error`, and this one comes without `error.details.error_code`, so neither field can tell it apart. Read the error's `message` and search only for "The block is bound to a different conversation". Leave the remaining text out of the comparison, because it can change.